A platform engineer named Ingrid is rolling out a setup in which Claude Code reports tool events to her team's web endpoint. Her developers work with the Bash sandbox turned on, and she wants a checklist of what the configuration may contain before she writes it.

The feature is an HTTP hook, a Claude Code hook of `"type": "http"` that sends event data as a POST request. On top of the fields every hook type shares, such as `timeout` and `statusMessage`, it takes four of its own. `url` is required. `headers`, `allowedEnvVars`, and `onFailure` are optional, and `onFailure` needs Claude Code v2.1.295 or later.

The sandbox adds one step. When the Bash sandbox is on, the host of the `url` has to be added to `sandbox.network.allowedDomains`. For `https://hooks.example.com/pre-tool-use`, Ingrid adds `hooks.example.com`.